**What's the fix for sandbox code calling `api.anthropic.com` with its own key? A working example would help.**

For self-hosted Claude Managed Agents (beta) sandboxes, the fix has two parts, and you need both:

1. Place a proxy outside each sandbox. It forwards only that session's calls to the API.
2. Block every other route from the sandbox to the API.

Without this, code in the sandbox can use a Developer API key of its own and send data out through features that contact other servers, such as the MCP connector.

The NVIDIA OpenShell sandbox example in the `anthropics/claude-quickstarts` GitHub repository shows the approach, under `managed-agents/self-hosted-sandboxes/openshell`. It uses a spawn script, meaning a script that the `ant` CLI calls to launch each session's sandbox.